# Troubleshooting Sign in with Claude setup

These entries cover common obstacles when adding Sign in with Claude (beta), which lets people access your app with their Claude account.

**I can't create the app in the Claude Console.**
Check two things. Setup requires the Admin role in a Claude Console organization, so confirm your role first. Then check how the organization is managed: one that is managed through a cloud provider can't create an app, even for an Admin.

**I want more people to try the sign-in before launch.**
Testing allows up to 10 test users. The steps that follow testing are verifying your app's domain and publishing the app for review.

**I published the app, but the public can't use it yet.**
Anthropic reviews an app before everyone can use it. No set review time exists, so there is no fixed date to count down to.

**My app is only for my own organization. Must I verify a domain and wait for review?**
No. An app limited to your own organization can skip both domain verification and review. An organization with invoiced billing can skip them as well.

**I can't find where to test sign-up from my connector.**
This option is for developers who manage a Verified connector. It lets people create an account with you while they connect the connector to Claude. Open your OAuth app in the Console and go to Settings > Connectors, where you link the connector and test sign-up.